"An invented result" is one of the gotchas listed for the outreach-composer skill in Anthropic's small-business plugin, kept in the GitHub repository anthropics/knowledge-work-plugins. It covers the case where Claude, drafting an outreach email, includes a made-up success claim such as "We helped a similar company cut costs 30%." The email is sent under the business owner's own name, so the owner is the one who will have to defend that claim on the call. The skill's guidance treats an untrue claim of this kind as "a real problem, not a stylistic one."